**Troubleshooting: a workflow run spent far more than the session budget**

*Applies to:* self-hosted Claude Managed Agents with dynamic workflows (beta), where an agent's script starts many agents in a background workflow run.

*Symptom:* A client set a small session budget, and the session's spending ended at several times that amount.

*Cause:* Reaching the budget doesn't cut off requests already in flight. Every agent that is running at that moment completes its current model request. A run can have many agents working together, so those final requests can add up to a multiple of a small budget. By default a single run may start 1,000 agents and continue for roughly a day.

*Fix:* Keep setting a session budget on each session whose agent has workflows, and lower server settings in the settings file according to the problem you have.

| Goal | Setting to lower | Scope |
|---|---|---|
| Smaller overrun | `workflows.max_live_threads_per_run` | Each new run |
| Smaller overrun | `workflows.max_live_threads` | All of a session's runs |
| Smaller runs | `workflows.max_agents_per_run` | Each new run |

The two live-thread settings reduce how many agents work at once, which leaves fewer requests to finish when the budget is hit. `workflows.max_agents_per_run` controls a different quantity: how many agents a new run can start. After editing, apply the change.

*If a run is spending right now:* the per-run settings cover new runs, so stop the open one with the `end-run <session-id> <run-id>` form of `cma-server sched -config /etc/cma-server/config.yaml`. An ended run can't be resumed.